**Decision guide: two AWS routes to Claude**

An AWS customer can reach Claude through Amazon Bedrock or through Claude Platform on AWS. Three questions separate them on pricing.

**Who operates the service, and how is it billed?**
Amazon Bedrock is partner-operated, which means the cloud provider invoices you. Claude Models on Google Cloud (Google managed) works the same way. Claude Platform on AWS is operated by Anthropic and billed through a marketplace, a group that also includes Claude in Microsoft Foundry and Claude Models on Google Cloud (Anthropic managed).

**Which price list governs?**
For Bedrock, the official Claude prices are at aws.amazon.com/bedrock/pricing/. For Claude Platform on AWS, usage is rated at Anthropic's standard per-model, per-feature rates.

**How is geography controlled, and what does it add?**

| | Amazon Bedrock | Claude Platform on AWS |
| --- | --- | --- |
| Mechanism | Choice of endpoint type | The `inference_geo` parameter |
| Unrestricted option | Global endpoint, with dynamic routing for maximum availability | `inference_geo: "global"`, the default, at standard pricing |
| Restricted option | Regional endpoint, with guaranteed data routing through specific geographic regions | `inference_geo: "us"` |
| Added cost | 10 percent over the global endpoint | 1.1x multiplier |
| Models covered | Starting with Claude Sonnet 4.5, Claude Haiku 4.5, and Claude Opus 4.5 | Claude 4.6 and later models |

The model cutoffs differ: Bedrock's premium begins with the Claude 4.5 models, while the `inference_geo` multiplier begins at Claude 4.6. If you choose Bedrock, first determine whether your application calls `bedrock-mantle` or `bedrock-runtime`, since the implementation of global and regional endpoints depends on it.